**Does MagicSchool have to rebuild its integration whenever Anthropic upgrades its models?**

No, by the account of Chris Rohlfs, MagicSchool's Staff Data Scientist for AI Trust, Safety, and Quality. He said: "When Anthropic upgrades its models, we don't have to rearchitect how we talk to them. Everything just works the same way." Rohlfs offered this as a reason that MagicSchool, a K-12 AI platform whose student-facing tools run on Claude, feels and appreciates Anthropic's leadership in API design. He tied the point to scale, saying that this kind of stability matters a lot for a company running millions of classroom interactions a week.